**Briefing for analysts reviewing asset-comps research**

The asset-comps skill in Anthropic's anthropics/life-sciences repository sets requirements for its Research phase that a reviewer can check the findings against.

**The subject asset.** This is the asset against which competitors are assessed, and its row in the main table is researched at the depth of Level 1, the threat level that gets exhaustive coverage. Each reported trial should show specific efficacy numbers with population, line of therapy and comparator. Safety should appear as incidence rates. Dose, frequency and route of administration should reflect the approval or the latest trial. The stage in the indication and region and the next stated milestone should each carry a source.

**Same-target rivals.** A Level 1 competitor with the same target calls for an account of how its mechanism differs from the subject asset's, a competitive threat assessment and a statement of timeline risk, which identifies who is ahead.

**The landscape.** One treatment of it covers all competitors. It should state what the current standard of care achieves, including the share of patients reaching treatment goals, along with unmet needs, approved and in-development combinations, and why withdrawn or failed programs stopped.

**Coverage.** The targets are 100% of Level 1 competitors with efficacy and safety data, at least 90% of Level 2 competitors researched, and Level 3–4 (early-stage) competitors at least identified with a mechanism. The subject asset needs efficacy, safety, and dosing and route. For the subject asset and Level 1, data confirmed not public satisfies the target.

**Claims of absence.** An empty ClinicalTrials.gov results record does not settle the matter, because the skill notes that a paper or abstract often exists when nothing is posted there. It tells Claude to search PubMed, conference abstracts and sponsor press releases as well before treating trial results as not public.